The Anthropic Software Directory Terms leave listing decisions to Anthropic. It has no obligation to include submitted Software (an MCP server, Skill folder, plugin, app, or other software, container, or data) in any Directory, meaning any Anthropic directory, repository, surface, or similar offering. Anthropic may remove or refuse to display Software or its content from some or all Directories at any time, for any reason, without liability to the submitter. Named examples are violations of the terms, user complaints, security concerns, and changes to the Software Directory Policy.